The tunnel command exits with an error because the port is taken. A developer testing a subtitle-timing agent for a video platform notices that something still answers on 8400 and is tempted to send requests anyway.

That would be a mistake. A self-hosted Claude Managed Agents server on Kubernetes is reached from a laptop by forwarding its port:

```bash
kubectl -n cma-server port-forward --address 127.0.0.1 svc/cma-server 8400:8400
```

With `--address 127.0.0.1`, the command fails when another program already holds the port. Whatever is answering is then that other program, and it could read the keys sent to it. Free the port and run the command again before doing anything else. Once the forward is up, leave it running in its own terminal and connect to `127.0.0.1`, not `localhost`.

The names in the command belong to a new install. A server values file with `earlierNames: true` uses different ones.